`POST /v1/organizations/ip_allowlist`, the write endpoint for the IP allowlist in the Claude Admin API (beta), saves nothing when it refuses a request. The outcome is less certain after a timeout, an automatic retry or a 503, because an earlier attempt might have been saved. A 503 means that the list couldn't be read or saved, or that the save couldn't be confirmed. In those cases, wait a few seconds and read the list before another attempt. Repeating an already saved write changes nothing, as long as nothing else changed the list.